When a worktree made by Claude Code shows original file content even though `refs/replace/` names replacement objects from `git replace`, the checkout skipped those replacements deliberately. Making the worktree manually with `git worktree add` and then launching Claude Code in it gets you the replaced content. Exporting an environment variable won't change the automatic checkout, because Claude Code disregards your exported value and always runs those git commands with `GIT_NO_REPLACE_OBJECTS=1`.